Marisol runs an on-call rotation and heard from a colleague that Claude Code can draw charts for her. She wants to know whether her own session has that ability before she asks for one.

The feature is the charts mod, one of the mods built into Claude Code. A mod is a plugin that changes how Claude Code looks and behaves, and this one gives Claude a tool for drawing charts. Its name is `cc-plugin-easel`.

To check for it, she types this at the Claude Code prompt:

```
/plugin
```

She then opens the **Built-in** tab and searches for `cc-plugin-easel`. On versions before Claude Code v2.1.333, the place to search is the **Installed** tab instead. The `mods active` line won't answer her question, because it omits built-in mods.